**Q&A: The Gainsight (Staircase AI) plugin in the Claude marketplace**

**Q: I keep seeing Gainsight mentioned alongside Claude. Is there something that actually connects Staircase AI to it, and what is it meant to do?**

Yes. Gainsight (Staircase AI) is a plugin listed in the Claude marketplace, where it appears under the tagline "Power AI Workflows with Customer Context." Staircase AI is a Gainsight product, and the plugin's job is to bring live customer intelligence from Staircase AI into Claude. The listing uses the word "live" for this information, and the tagline's "customer context" refers to the same material: what Staircase AI holds about customers. The listing page carries an "Add to Claude" button.

**Q: My understanding is that the Gainsight (Staircase AI) plugin only gives Claude customer risk information. Correct?**

No, risk is just one item among several. The Claude marketplace listing for Gainsight (Staircase AI) says the live customer intelligence it draws from Gainsight's Staircase AI includes customer sentiment, risk, engagement and insights. The listing also states the purpose of supplying this information to Claude: "so every answer, insight, and recommendation is grounded in real customer context." That sentence is the listing's own description of the plugin's aim. The four kinds of intelligence are introduced with the word "including," so they are named as examples of what comes in from Staircase AI.

**Q: Tool names for the Gainsight Staircase plugin?**

Two tools are named on the Gainsight (Staircase AI) listing in the Claude marketplace:

- `staircase_query`
- `staircase_fetch_evidence`

Both names begin with the prefix `staircase_`, which matches the name of Gainsight's Staircase AI product. They appear under the "Tools" heading of the listing, and they are the only two entries there. The plugin they belong to brings live customer intelligence from Staircase AI into Claude, covering customer sentiment, risk, engagement and insights.